Claude for PowerPoint is a sidebar in Microsoft PowerPoint for drafting, editing and restructuring presentations through conversation, and it keeps the existing template and brand styling intact. It turns an outline, document or set of notes into a first-draft deck. It tightens slide copy, adds speaker notes and adjusts tone for an audience. On an existing deck, it reorders sections, splits dense slides and merges overlapping ones. It also applies consistent formatting throughout and suggests which layout or chart type fits a slide.